**We're about to roll out our very first Claude Code managed settings, only to set a proxy for Claude Desktop local sessions. Any side effects, or is it just the `env` block?**

There are two to plan for. First, on any computer that has no Claude Code managed settings so far, set the `parentSettingsBehavior` key to `"merge"` along with your proxy variables. That keeps the policy that Claude Desktop passes to sessions in effect. Second, Windows has an extra consequence: once you create a managed settings file there, developers lose WSL sessions, and they stay unavailable until you, as administrator, allow them. Deploying proxy variables for local Code tab sessions this way also requires Claude Desktop v1.44121.0 or later on developers' machines.